# Choosing between `run`, `spawn`, and `open` in a Claude Code mod

The `$.process` namespace of the Claude Code mods API gives a mod three ways to start a program. The right one depends on how long the program runs and whether the mod needs to talk to it.

| The mod needs to | Method |
| :- | :- |
| Run a command and collect its result when it exits | `$.process.run` |
| Follow a long-running command's output as it arrives | `$.process.spawn` |
| Write to a process and read back from it | `$.process.open` |

**Choose `run` for short commands.** A call such as `run(['git', 'status'])` passes an argument list with no shell. It resolves to `{ exitCode, stdout, stderr }` for any exit code, zero or not. It rejects when the program can't start or is still going at the timeout, 30 seconds by default, so it belongs inside `try` and `catch`.

**Choose `spawn` for streamed output.** Plan for a late refusal. Another mod can refuse the call after the command has already produced output or exited, and nothing the command did is undone. The call rejects with a message ending in one of two strings plus the refusing mod's reason. `$.process.spawn started, and a plugin withheld its result:` means that mod hadn't read the output to the end, and Claude Code stops the command if it's still running. `$.process.spawn ran, and a plugin withheld its result:` means that mod had read all the output, so the command had exited.

**Choose `open` for two-way work**, on Claude Code v2.1.336 or later. `open({ argv: ['cat'] })` resolves with a `token` field that identifies the process. Pass it to `send`, `read`, `signal`, `end`, and `close`, as in `read({ token })`.